**Q: My agent leans on tools heavily: server tools, MCP, forced tool use, async tools. Will the backup model in `fallbacks` be able to use them?**

Mostly. In server-side fallback (beta, Claude API), server tools, the MCP connector and the advisor tool carry over, and the fallback model can call them. One loss is silent: once a fallback model takes over, images from MCP tools are left out, and no error tells you so.

Two features restrict which models you can name. If the request forces tool use, every model in your `fallbacks` list must accept forced tool use. If it uses async tools, every listed model must support them. With `"default"` routing under `server-side-fallback-2026-07-01`, models lacking async tool support are skipped.